**Avoiding a refused detach when Anthropic Human Review is off**

A request that detaches your Amazon S3 bucket from a workspace on Enterprise Frontier Safeguards (EFS, a Claude Platform beta) might be refused if Anthropic Human Review stays off afterward. The Admin API lets you switch the review on within the same workspace update, using the `human_review` field of `inference_data_privacy` with type `enabled`. This Python SDK call does both and prints the resulting storage type:

```python
client = anthropic.Anthropic()

workspace = client.beta.organization.workspaces.update(
    "wrkspc_01JwQvzr7rXLA5AGx3HKfFUJ",
    inference_data_privacy={
        "safeguards_storage": {"type": "internal"},
        "human_review": {"type": "enabled"},
    },
    betas=["efs-2026-10-01"],
)

privacy = workspace.inference_data_privacy
if privacy and privacy.safeguards_storage:
    print(f"safeguards_storage: {privacy.safeguards_storage.type}")
```